Samir, an Owner of his company's Team organization, has just changed several Claude admin settings. Before he announces anything to staff, he wants proof that the change worked, and his plan so far is to message a colleague and ask what they see.

A single page gives him the answer. Samir was enabling Projects, the public beta in which Claude coordinates related work in one conversation and starts a thread for each task. On Team and Enterprise, an Owner enables it by turning on **Cloud sessions**, **Chat and Cowork unified** and **Project coordinator**, in that order.

To confirm that Projects are on, Samir goes to claude.ai/code/projects/browse and checks that the page has a **New project** button. If it doesn't, he can recheck the three settings and the organization and seat requirements, because some organizations can't use Projects.